**Q: My cleanup plan for a custom skill on the Claude API is to remove each version one at a time and then remove the skill. Is that sequence necessary?**

A single call is enough. In the Anthropic Python SDK, `client.skills.delete(skill_id)` deletes the custom skill, and deleting a skill also deletes all of its versions. The Claude Cookbook custom Skills tutorial (October 15, 2025) wraps that one call in a helper:

```python
def delete_skill(client: Anthropic, skill_id: str) -> bool:
    try:
        # Deleting a skill also deletes all of its versions
        client.skills.delete(skill_id)
        return True
    except Exception as e:
        print(f"Error deleting skill: {e}")
        return False
```

Pass the skill's `id`, which comes from `client.skills.create` or `client.skills.list(source="custom")`. Check it before running the call, because every version of that skill is deleted along with it.